**Q: Some of my requests to Claude on Amazon Bedrock don't need any special role. Can I keep my code simple and always send the system prompt, just set to "" when I have nothing to say?**

That isn't allowed. A system prompt passed to Claude through the Amazon Bedrock `converse` call cannot be an empty string; it must contain at least one character. When a request needs no role, leave the `system` parameter out of the call. In Python, add it only when there is a value:

```python
params = {"modelId": model_id, "messages": messages}

if system:
    params["system"] = [{"text": system}]

response = client.converse(**params)
```

Here `system` is your prompt text, `client` is the Amazon Bedrock client, `model_id` identifies the Claude model and `messages` is the conversation. With no system prompt, Claude responds as its default self.